`settings.instructions` is the optional string that holds instructions for Claude on `anthropic_beta_claude_tag_slack_channel`, the Anthropic Terraform provider's resource for a Slack channel set up for Claude Tag. It takes up to 8,192 characters, and the count is made after leading and trailing white space is trimmed. Either null or blank text clears the instructions.

```terraform
settings = {
  enabled      = true
  instructions = "Keep replies short."
}
```